**One agent per branch library, created on the fly**

A county library system wants its cataloguing agent to set up a helper for each branch: define an agent, create an environment, start a session and run a deployment. The developer writes these Claude API calls into code that executes in a `limited` cloud sandbox on Claude Managed Agents (beta, header `managed-agents-2026-04-01`), using the library's own key.

Owning the key doesn't exempt them. From that sandbox, creating or updating agents, sessions, environments or deployments fails with a key from any organization, and so does running or unpausing a deployment. The session's organization receives 400, while another organization's key receives 400 or 403. These errors arrive in stages from December 14, 2026.

The branch setup logic should run outside the sandbox, for example on the library's servers, even if the calls currently go through.